A team working with Claude Code may decide that commits to main are off limits, that no bash command containing `rm -rf` should run, or that the production config directory must not be written to. Rules like these need to be guaranteed, and a prompt only suggests them. The mechanism that enforces them is a PreToolUse hook, a command that always runs ahead of a tool call and can stop it from executing.